After a sweep finds gaps between a privacy policy and actual practice, the urgency depends on the label. Anything marked REQUIRED calls for a decision before the related feature or processing launches, and right away if it has already gone live. Items marked ADVISABLE are less pressing and are worth handling at the next policy refresh. These instructions, together with the next scheduled sweep date, make up the Next steps section of the sweep report in the privacy-legal plugin's policy-monitor skill, from the anthropics/claude-for-legal repository.